The README of Anthropic Sandbox Runtime (srt) carries a warning about two risks in its domain-based network filtering. The first is that allowing a broad domain such as `github.com` may permit data exfiltration; as an example, the README says that allowing `github.com` lets a process push to any repository. The second is that in some cases it may be possible to bypass the network filtering through domain fronting.